A hand-edited spreadsheet is how the platform engineer at a fitness equipment maker tracks the company's Claude accounts: one for office staff, one for the live coaching app, and one for its pre-release build. It goes stale every month.

Claude Enterprise supports this layout with a parent organization that has many linked organizations beneath it, both claude.ai and Claude Console ones. Identity, SSO, and SCIM are shared among them. API keys, projects, members, and billing belong to each organization separately, so the production app and its staging copy do not share keys or a bill.

The spreadsheet can be replaced with the List organizations capability of the Compliance API, which lists the linked organizations with one key. The parent itself carries no workloads and does not appear in Claude Console.